**Anthropic Python SDK 1.13.0**

Version 1.13.0 of the Anthropic Python SDK was released on 2026-10-09 with changes in two areas. For Managed Agents, it added three things: workflows, multiagent configuration and thread status filtering. For analytics, it added types that cover the Chat and Cowork unified analytics metrics.